An MCP elicitation form is built by Claude from a schema that a remote MCP server sends during a tool call, so the person can supply input. In a Claude chat conversation on specification version 2026-07-28, such a form should have at most 64 fields. A larger form isn't guaranteed to work: Claude can refuse it, or it can drop the fields beyond the limit.